A freelance developer named Tobias builds a Mac tutoring app with Zoom calls inside it. A newer Zoom package has come out, and he is wondering whether he can simply swap it in.

The versioning and compatibility reference for the macOS Meeting SDK in the Zoom plugin for Claude, a partner-built plugin in Anthropic's knowledge-work-plugins repository, recommends two practices here. The first is to pin the exact SDK package, meaning that the project is fixed to one specific version. The second is to re-test the controller/delegate contracts on upgrade, that is, the behavior the app's code relies on from the SDK's controllers and delegates.

For Tobias, this means recording the full version string of the package he ships, and running his controller and delegate code through testing again each time he moves to a different package.